On a coffee-subscription company's dashboard, the oldest objects in the bucket Anthropic writes to keep vanishing after about four weeks. The on-call developer suspects a rogue cleanup script and starts searching cron jobs.

No script is responsible. The bucket belongs to customer-owned storage, the Enterprise Frontier Safeguards (EFS, beta) option that keeps a workspace's Sealed Safety Data in your own cloud account. On Google Cloud Storage, the bucket carries its own lifecycle rules. They delete each object of Sealed Safety Data once it's past 28 days old, and permanent removal follows at least a day later. Removal therefore happens in two stages: deletion after day 28, then permanent removal no sooner than one day afterward. What the dashboard shows is the expected expiry, performed by the bucket itself.